Wanting a tighter setup, a platform engineer trimmed the list of things the AI job was allowed to do, keeping only shell access and file editing. Since then Claude has stopped posting comments and opening merge requests.

The job uses Claude Code for GitLab CI/CD, a beta integration maintained by GitLab. The `--allowedTools` flag lists the tools that are enabled for the run. When a job can't write comments or open merge requests, check that the `mcp__gitlab` tool is enabled there. The engineer should put it back:

```yaml
script:
  - /bin/gitlab-mcp-server || true
  - >
    claude
    -p "Review and update code as requested"
    --permission-mode acceptEdits
    --allowedTools "Bash Read Edit Write mcp__gitlab"
    --debug
```

Should the symptom remain, the other causes to rule out are insufficient `CI_JOB_TOKEN` permissions and a job that lacks merge request context.